**The work item's secret in self-hosted Managed Agents**

The work item's secret is one of the requirements for using memory stores in a self-hosted Claude Managed Agents sandbox (beta on the Claude API). A work item is what a worker claims in order to serve a session, and the worker is the process that downloads and syncs that session's memory stores. When your own code launches the worker, that code must forward the secret to it.